An IT administrator at a logistics firm listed an in-house Claude Code plugin for her team. Its author added a call to record usage events, and the call comes back refused with a reason.

The refusal comes from the gate in Claude Code's built-in `telemetry` mod, which sits above the mod's `telemetry.log` and `telemetry.mark` hooks. The gate serves two kinds of caller: plugins built into Claude Code, and installed plugins that the host holds as official, such as those from an official marketplace. A row or a mark from any other plugin, whether a person installed it or an administrator listed it, is refused, and the refusal gives a reason.

To tell callers apart, the host stamps every call with the plugin that raised it, as `next.origin`. The gate reads three fields from that stamp: `tier`, `isOfficial` and `pluginId`.